**Can we delete our approval code after migrating from `always_ask` to `auto`?**

*As I understand it, `auto` in Claude Managed Agents means the server says yes or no by itself, so nobody on our side is involved anymore.*

Keep the code. The `auto` permission policy in Claude Managed Agents (beta) has three outcomes: the server allows the call, denies it, or reaches no determination. In that third case the call evaluates to `ask` and waits for you exactly as it would under `always_ask`. The tool-use event then contains:

```json
"evaluated_permission": "ask",
"evaluation": {"type": "auto", "evaluated_permission": {"type": "ask", "reason_code": "indeterminate"}}
```

Answer it with a `user.tool_confirmation` event. These pauses don't make `auto` a human checkpoint, since no person reviews calls the server allows. Tools that require review before running belong on `always_ask`.